Location data in Anthropic's consumer products, such as Claude Free, Pro and Max, falls under two headings. The first is optional collection for product features, which a user is able to disable. The second is mandatory collection for platform security and anti-abuse, which has no off switch. The same split applies to Claude Code when it is used by accounts on those plans.